A furniture retailer's developer filters Claude usage to one model and gets back nothing, with a successful status code. He nearly reports that the product-advice bot went unused all week, then spots a typo in the model name.

On Claude Platform's beta Usage and Cost Analytics API (`/v1/organizations/analytics/usage` and `/cost`), an empty result doesn't always mean zero spend. There are three other causes:

- **A filter value that matches nothing.** A misspelled `models[]` value or an unknown ID returns no rows instead of an error.
- **Certain filters on Claude Enterprise.** There, filtering on `api_key_id`, `workspace_id` or `service_tier` also matches nothing.
- **Data that hasn't landed.** When nothing has arrived yet for any part of the range, `data` is empty and `data_refreshed_at`, which marks where complete data ends, is `null`.

Check `data_refreshed_at` first, then rerun without filters to test the filter values.